**Claude apps gateway: what running it involves**

Claude apps gateway is a service that an organization deploys and that Claude Code users sign in to. Running it has three parts. First, you register an OAuth client in your identity provider (IdP). Second, you deploy the gateway as a container, for example on Kubernetes or Cloud Run. Third, you operate it day-to-day, which covers health checks, secret rotation, upgrades and security. The gateway takes its options from a file named `gateway.yaml`, which it reads at boot.